Finance analyst Renée wants to know which servers carry which labels in Datadog, and she has spotted one machine whose labels look wrong. Datadog calls these labels tags, and its REST API has one path for the whole fleet and another for a single host.

According to the endpoint reference in the `datadog-api` skill, which belongs to the datadog plugin in Anthropic's claude-tag-plugins repository, `GET /api/v1/tags/hosts` returns all tags by host. That gives Renée her overview in one request.

To work on the one machine, the path adds the host: `/api/v1/tags/hosts/{host}`. That path accepts four methods, so the same address serves for reading the host's tags and for changing them.

```
GET /api/v1/tags/hosts
GET/POST/PUT/DELETE /api/v1/tags/hosts/{host}
```

Any request with a body needs the `Content-Type: application/json` header.